**Applications, samples, guides and definitions: four kinds of Claude Platform reference**

Material for building with Claude comes in different sizes, from a complete application down to the meaning of one term. Four of Anthropic's learning resources cover that range.

The largest unit is a whole application. Claude Quickstarts are applications built with the Claude API that a developer can deploy. Anthropic hosts them on GitHub, in the repository at https://github.com/anthropics/claude-quickstarts.

Code samples are the subject of the Claude Cookbook. Found at https://platform.claude.com/cookbook, it collects samples and implementations that are replicable, which means that a developer can reproduce them. Both the Quickstarts and the Cookbook involve code, but the first offers deployable applications and the second offers samples and implementations.

Production guidance comes from the use case guides. They treat common use cases in depth and address how to build them with Claude for production. The overview page, https://platform.claude.com/docs/en/about-claude/use-case-guides/overview, is the entry point.

The smallest unit is a definition. When a guide or a sample uses unfamiliar vocabulary, the Claude Platform glossary at https://platform.claude.com/docs/en/about-claude/glossary is the place to look. Its scope is the key terms and concepts for working with Claude and with language models.

| Resource | What it contains |
|---|---|
| Claude Quickstarts | Deployable applications built with the API |
| Claude Cookbook | Replicable code samples and implementations |
| Use case guides | In-depth production guides for common use cases |
| Glossary | Key terms and concepts |